**Q: Our frontend and backend live in separate GitHub repos. Do I need two Claude Managed Agents sessions, one for each?**

One session can mount both. Repositories are session resources, and in the Go SDK the resources are a slice with one `OfGitHubRepository` entry per repository:

```go
resources := []anthropic.BetaSessionNewParamsResourceUnion{
    {
        OfGitHubRepository: &anthropic.BetaManagedAgentsGitHubRepositoryResourceParams{
            URL:                "https://github.com/org/frontend",
            MountPath:          anthropic.String("/workspace/frontend"),
            AuthorizationToken: "ghp_your_github_token",
        },
    },
    {
        OfGitHubRepository: &anthropic.BetaManagedAgentsGitHubRepositoryResourceParams{
            URL:                "https://github.com/org/backend",
            MountPath:          anthropic.String("/workspace/backend"),
            AuthorizationToken: "ghp_your_github_token",
        },
    },
}
```

Every entry has its own `URL`, `MountPath` and `AuthorizationToken`, so the token is written on each one even when the value is the same. Pass the slice as `Resources` in `anthropic.BetaSessionNewParams` when you call the beta method `client.Beta.Sessions.New`.